A graduate student in a plant genetics lab inherited a set of sequencing analyses from a colleague who moved on. Every few days a run breaks in a new way, and she wants one short place to look before asking anyone for help.

Anthropic's knowledge-work-plugins repository on GitHub has such a page. Its bio-research plugin, a package of tools for early-stage life sciences R&D that works with Cowork or Claude Code, includes a skill called nextflow-development. That skill's troubleshooting reference, at `bio-research/skills/nextflow-development/references/troubleshooting.md`, gives quick fixes for common problems in nf-core pipelines, which are run with Nextflow.

It is organized into eight topics: exit codes, HPC/Singularity issues, pipeline failures, RNA-seq problems, Sarek problems, ATAC-seq problems, resource management and getting help. She can start with the topic that matches her symptom, such as a numeric exit code or a missing file.